An LLM or a malicious client can influence the arguments of an MCP (Model Context Protocol) tool call, and on the Streamable HTTP transport those arguments can end up as HTTP header values. For that reason neither a server nor an intermediary, such as a load balancer or proxy, may rely on such values as trusted input when making a security-sensitive decision. This MUST NOT rule appears in SEP-2243 (HTTP Header Standardization for Streamable HTTP Transport), created 2026-02-04 and now Final. Protocol changes made after finalization are found in the current MCP specification, not in the SEP.